An update that shows up right behind tool results, with no indication of who sent it, might be ignored by Claude Opus 5.6. A coding agent built on the Claude API can run into this when it passes along new state in the middle of a tool loop. Starting the application's own text with a line such as "This app received the following while you were working." names the source. The advice applies to a mid-conversation system message, a `role: "system"` entry appended to `messages[]`, when it is placed after tool results on Claude Opus 5.6.